Having no preference about geography, the developer of a trivia-night question writer plans to leave the location line out of her Google Cloud settings. Her agents run on a self-hosted Claude Managed Agents server with `inference.provider: vertex`, the value for Claude Models on Google Cloud (Google managed).

The line can't be dropped, because `inference.region` is required under `vertex`. It accepts either a location of Google Cloud's Agent Platform that offers the models in use, `us-east5` being one example of a location, or the word `global`:

```yaml
inference:
  provider: vertex
  region: global
  project_id: my-project
```

The last line deserves attention too. `inference.project_id` identifies the project in which the calls are made, and that same project receives the bill, so she enters the project that should pay for the agents' model usage.